**Project tools in the Linear connector for Claude**

The Linear connector for Claude offers four tools for projects in Linear, the project management tool. Its Claude marketplace listing names them as `list_projects`, `get_project`, `create_project` and `update_project`. By their names, the first two retrieve projects and the last two create a project or change one. Managing projects with natural language is one of the purposes that the listing gives for the connector.